**Q: Is there one fastest Claude API configuration I can copy for everything?**

No. The Claude Cookbook on latency optimization (November 2, 2026) concluded that no configuration is universally fastest. Its two example products started from the same agent and the same levers, and both ended up on Opus 5.5 at low effort with fast mode, yet with different agent loops. The chat agent, judged on how long the whole task takes, added prefetching of the first lookup and bigger pages for long results. The phone line, judged on its first token, used neither. Which wait your users feel determines the loop, and your numbers will most likely differ from that synthetic workload.